Two candidate Google Cloud Storage buckets were registered with Anthropic for a sailing-school booking app, and the team picked one. The developer starts drafting a support email asking to have the spare entry removed.

No email is needed. The entry is an External Storage, Anthropic's record of a bucket in customer-owned storage for Enterprise Frontier Safeguards (beta). If no workspace has ever used it, its status is `pending_configuration` or `available`, and an Admin API delete takes effect at once. With the Python SDK:

```python
client = anthropic.Anthropic()

deleted = client.beta.organization.external_storage.delete(
    "estrg_01SDCCSbTxrXDpWc1phhtcfK"
)

print(f"id: {deleted.id}")
```

The response includes the record's `id`. The Claude Console offers the same cleanup: under **Storage destinations**, open the row menu of an entry showing **Needs setup** or **Ready** and select **Delete**. The bucket and Anthropic's grants stay in the Google Cloud project.